# Test plan: replies cut by `linked_organization_billing_unavailable`

Scope: a service that calls the Claude API and charges usage to customers' own Claude organizations through linked billing (Claude Platform OAuth, beta). The error under test means that Anthropic can't bill the customer's organization, or that a reply in progress was cut. Each case uses a mocked response.

**Case 1: streamed `/v1/messages`.** Mock HTTP `200`, some content, then an `error` event. Assert that the reply is marked as failed. This Python check runs on the event's parsed JSON:

```python
def is_billing_cut(payload):
    err = payload.get("error", {})
    code = err.get("details", {}).get("error_code")
    return (err.get("type") == "billing_error"
            and code == "linked_organization_billing_unavailable")
```

Also assert that detection doesn't depend on the Anthropic SDK's 402 error class, which doesn't catch this event.

**Case 2: streamed `/v1/chat/completions`.** Mock HTTP `200` and a last `data:` line holding an OpenAI error object with `billing_error` in `error.code`. Send no `[DONE]` afterward, since the API sends none. Assert that the reader neither waits for `[DONE]` nor reports success.

**Case 3: no streaming.** Mock HTTP `402`. The API returns it both when billing was impossible before the reply started (a suspension, for example, with no reason stated) and when the reply was cut midway. Assert that the customer is given both instructions: check their Claude account and billing status with Anthropic, and buy credits on their Billing page.

**Case 4: cost records.** For a cut reply, assert that neither our account nor the customer's is recorded as paying. Add a variant in which Claude finished a turn before a web search and the cut came later. The customer pays for that finished step.